# Near-miss report: an early click on Claude's Platform Zero Data Retention terms

**Summary.** Our admin was about to accept the terms for offering zero data retention (ZDR) to end customers, meaning our own customers whose requests we run on Claude Platform. An engineer asked to pause, and nothing was accepted that day.

**What was correct.** Obtaining the terms early was allowed. A company can get them while its end-customer organization and user profile IDs are unfinished, and we had identified an admin able to accept in Anthropic's Verification Portal.

**What we had missed.**

1. We have Legacy ZDR. In that situation, accepting in the portal turns on access with ZDR to the models the terms cover, in every workspace without 30-day retention in the organizations serving our end customers. Anthropic's guidance on separating eligible traffic is to be read before accepting, and nobody had read it.
2. Our three organizations are linked in the portal. One acceptance in an organization on the Claude API covers each linked organization set to **Customer use**, HIPAA-ready ones excepted. The admin had assumed the click affected one organization, which is how unlinked organizations work: each accepts separately.
3. Our internal Claude usage ran alongside customer traffic, and we had not checked whether it needs a separate organization.

**Related finding.** An announcement to customers was scheduled for the hour after acceptance. It has been withdrawn. A customer may hear that ZDR applies only when access is on, their eligibility is recorded, they are marked eligible, and their traffic has moved.

**Actions.** Read the separation guidance, list the workspaces without 30-day retention, settle the internal-usage question, then reschedule acceptance.